`"deny"` under the `auto` permission policy in Claude Managed Agents covers more than risky calls, and the `reason_code` in the event's `evaluation` object tells the cases apart. With `high_risk`, the server evaluated the call as high-risk. With `indeterminate`, the server reached no determination and did not hold the call for approval, which can happen, for example, because the organization is out of credits or at a spend limit.